**Q: We're an HCLTech client. My understanding is that we'd be able to try Claude on our own systems before putting it into production. Did I get that right?**

Yes, that matches what Anthropic announced on October 21, 2026. Anthropic said that, through HCLTech's dedicated Anthropic Business Unit and Center of Excellence, HCLTech's forward-deployed engineers would set up secure sandbox environments. In those sandboxes, clients can test Claude against their own systems and data before deploying. The Business Unit and Center of Excellence is one of three places where HCLTech was bringing Claude into its business, and the announcement said each was being designed with guardrails and human review.